**Q: There are a lot of guides linked from the Zoom plugin's Linux Video SDK skill. If I'm brand new, what order should I read them in?**

A: The video-sdk/linux skill in the partner-built Zoom plugin for Claude (anthropics/knowledge-work-plugins) gives newcomers to the Zoom Video SDK a four-step path. It starts with SDK Architecture Pattern, a universal 3-step pattern for any feature. Session Join Pattern follows, with complete working code to join a session. Third is Raw Data vs Canvas, flagged as critical because Linux has no Canvas API and offers raw data only. Raw Video Capture comes last and covers capturing and processing YUV420 frames. Among its reference links, the skill also points to Singleton Hierarchy, a 5-level SDK navigation map.